A breakdown diagnosis record that lacks its `safety_flagged` value is not ranked by minutes, not ranked by frequency, not added to any total and not priced until the flag is known. Marking such a record "unknown" while still ranking it does not count as a block. In the `daily-production-report` skill of Anthropic's Claude for Manufacturing plugin, the record is shown only with its asset, start time and the reason for the block, in a separate list placed first, above the two downtime rankings, under the title "Blocked — safety status unknown".